The operations director at a small charity has seen her developers get real use out of an AI assistant, and she wonders whether the people who write decks and juggle calendars could benefit too. One example comes from RAINN, the Rape, Abuse & Incest National Network, whose CTO, William Bondurant, described in an interview with Anthropic how the organization uses Claude outside engineering. RAINN's communications team uses Claude connectors, links between Claude and applications the organization already uses, to fast-track everything from presentations to creative briefs. Bondurant also said he no longer schedules his own meetings: "Cowork does it." His reasoning was that having Claude help with administrative tasks frees up resources for core services, which at RAINN means confidential support for survivors of sexual violence.